Out of habit, Gareth put his firm's add-on under `ProgramData` on the Windows machines, where he keeps other shared application files, and Claude Desktop on 3P never showed it. On the Macs he left the folder writable by the staff group so colleagues could tweak it.

Both choices need correcting. When the organization plugins directory (`org-plugins/`) exists, Claude Desktop treats it as something an administrator provisioned, so only administrators should be able to create or modify it.

On Windows, Claude Desktop reads `C:\Program Files\Claude\org-plugins\`. It uses `Program Files`, not `ProgramData`, so that only administrators can create or modify the directory.

On macOS, the path is `/Library/Application Support/Claude/org-plugins/`. Gareth makes `root` the owner of that directory, everything in it, and the `Claude` folder above it, and gives group and others no write access to any of them.